**When Claude can't find the code behind a moved figure**

A figure brought over from the Claude Science desktop app may lack its script if the move into Claude happened on or before December 16, 2026. Provided the project hasn't been shared, upgraded, or archived since then, the script can still be added:

1. Quit the Claude Science app.
2. Reload claude.ai/move-claude-science.
3. Add the work a second time.
4. Open a new chat inside the project.
5. Tell Claude to use the figure's saved script in "How this was made - more.txt".